Where should the debugging start when an agent says too little? The owner of a bot that hunts down flaky tests in a CI pipeline has a paragraph of "please narrate more" ready to paste into its Claude Fable 5.1 system prompt. That paragraph belongs last.

The work has three steps, in this order:

1. Confirm that the client receives progress updates at all. They arrive as `thinking` blocks, which are empty under the default `thinking.display` of `"omitted"`. Set `"updates"` (beta, header `thinking-display-updates-2026-08-18`) or `"summarized"`.
2. Audit the prompt and remove instructions that suppress narration, such as "hold all findings for the final response."
3. If updates are still too few, add a short system prompt line that says when to write user-facing text and what each update should contain.

The first step matters because the updates might exist without ever reaching users.